**Bun's compile step: orchestrator and fixer agents**

The compile step of Bun's Zig-to-Rust migration, step 4 in Anthropic's process for migrations with Claude Code, ran through an orchestrator script that invoked the compiler once across the whole workspace. "Fixer agents" then worked through the error list in parallel with adversarial review, and the build ran again, repeating the cycle. Jarred Sumner hit thousands of Rust module errors that surfaced after fixing cyclic imports that Zig's lazy compilation tolerated. He fixed the loop by encoding logic to classify whether to delete a dependency, move it, or restructure the boundary.